Place cards, coat hooks, name tags and a door sign are among the uses that one Claude marketplace description gives for decorative lettering. The lettering may be requested under four names: bubble, balloon, puffy or graffiti letters. The text itself can be the alphabet, a few words, a list of names or just one name. According to that description, such a request is the occasion to use `bubble-letter-generator`, a component included in the Bubble Letter Generator plugin.